At a theater's box office, a Go service pulls prepared Claude API requests from a database. It needs to read each request's token limit for a report, then send the request exactly as saved.

The Anthropic Go SDK splits this into two calls. `UnmarshalJSON` fills the struct's fields so that code can read them. `param.SetJSON`, which needs SDK v1.20.0 or later, attaches the raw JSON so that nothing is lost.

```go
var params anthropic.MessageNewParams
if err := params.UnmarshalJSON(b); err != nil {
	panic(err)
}
param.SetJSON(b, &params)
fmt.Println(params.MaxTokens)
```

For `MessageNewParams`, the attached JSON is what gets sent in place of the body fields, even when a field is changed afterward. The same pair suits JSON from middleware or a previous request.

One exception applies. When the value is itself a union, such as a single `MessageParam` or `ToolUnionParam`, skip `UnmarshalJSON`: if it fills a variant, the SDK sends that variant instead of the raw JSON.